**Q: Prompt tweaks have plateaued on our legal summaries. I figured fine-tuning is offered on every platform that serves Claude, so can we just switch it on?**

Fine-tuning exists, but not everywhere: it is currently only available through Amazon Bedrock, so plan for that platform if you want it. It is also more than a switch. Fine-tuning is an advanced technique in which Claude is trained on a custom dataset that matches your particular legal summarization needs, and that training is what makes it adapt to your use case. You supply the dataset, built from original documents and corrected summaries. More detail is in the AWS launch blog: https://aws.amazon.com/blogs/machine-learning/fine-tune-anthropics-claude-3-haiku-in-amazon-bedrock-to-boost-model-accuracy-and-quality/